`/exit`, `/quit`, `/logout`, `/login`, `/resume`, `/model`, `/effort` and `/fast` run in Claude Code agent view itself (research preview) instead of dispatching a new background session.

- `/exit` and `/quit` close agent view.
- `/logout` signs you out.
- `/login` opens the sign-in dialog.
- A bare `/resume` opens a picker of the repository's past sessions.
- `/model`, `/effort` and `/fast` set what the sessions you dispatch next start with.

`/effort` and `/fast` require Claude Code v2.1.299 or later.